**Where do options like the waiting room, recording and alternative hosts go when scheduling a Zoom meeting, and what kind of values do they take?**

They belong in the nested `settings` object. The scheduled-meeting example in the Zoom plugin's rest-api skill (a Claude plugin in anthropics/knowledge-work-plugins) uses five booleans: `host_video`, `participant_video`, `join_before_host`, `waiting_room` and `mute_upon_entry`. It gives `approval_type` as a number, sets `auto_recording` to the string `"cloud"`, and passes `alternative_hosts` as an email address string.

```json
"settings": {
  "host_video": true,
  "participant_video": false,
  "join_before_host": false,
  "waiting_room": true,
  "mute_upon_entry": true,
  "approval_type": 2,
  "auto_recording": "cloud",
  "alternative_hosts": "alt.host@example.com"
}
```